A commercial cleaning company uses Zoho Books, and its finance assistant needs two lists by Friday: who is overdue, and what the company still owes.

The report-builder skill in Anthropic's Small Business plugin builds AR aging, overdue customer invoices grouped by lateness, from `list_invoices` with `status=overdue`, bucketed on `due_date`. For a per-customer figure it calls `list_contacts` with `filter_by=Invoice.OverDue` and reads `outstanding_receivable_amount`.

The payables side is narrower. According to the skill, Zoho Books has no bill object and no vendor payments, so AP is purchase orders and expenses only. It is treated as open commitments: open items from `list_purchase_orders` plus `list_expenses` with `status=unbilled`. The assistant's second list therefore shows those commitments and no vendor bills.